**Q: Our IP group is a mix of lawyers, paralegals, a brand person and legal ops. Is the claude-for-legal IP Counsel Plugin just for attorneys?**

No, the plugin (`ip-legal`) lists six roles, each with its primary workflows. In-house IP counsel use it for enforcement decisions, clause review, portfolio oversight and freedom-to-operate (FTO) triage. IP paralegals or specialists handle portfolio and renewal tracking, clearance first passes and matter intake. Brand protection managers work on cease-and-desists, DMCA takedowns and watch-service follow-up. Trademark and copyright prosecutors get clearance, clause review and portfolio maintenance, but not patent claim drafting. Law firm IP associates use matter workspaces per client, clearance and FTO triage, and clause review. Legal ops staff managing an IP portfolio rely on the registration tracker, renewal deadlines and open source (OSS) compliance checks.